A Slack workspace admin has one afternoon to link company tools to @Claude for the oncall rotation and can't get through all of them. He wants to know where to begin.

The README of the `claude-tag-oncall` plugin, in Anthropic's `anthropics/claude-tag-plugins` repository, lists what the plugin works best with, roughly in priority order:

1. Code host (GitHub, GitLab)
2. Metrics / monitoring (Datadog, Grafana, CloudWatch, New Relic)
3. Error tracking (Sentry)
4. Paging / incidents (PagerDuty, Opsgenie, incident.io)
5. Tickets (Jira, Linear)
6. Runbooks / docs (Notion, Confluence, Google Drive)
7. Feature flags (LaunchDarkly or similar)
8. Status page

He can work down from the top. Claude doesn't need all of them connected, and none are required to start, though the README singles out a monitoring connector as "extremely important, not a nice-to-have".